**Timeline: Brian Impact Foundation's path to reviewing 20,000 candidates**

This sequence follows Anthropic's customer case study of Brian Impact Foundation. Only the first stage has a calendar date; the others are given in order.

**2021: the pledge.** Kakao founder Brian Beom-su Kim committed to giving more than half of his net worth, which stood at $8.9 billion, to social causes. He launched Brian Impact Foundation to support individuals and organizations using technology, and AI in particular, to solve social problems.

**Before choosing Anthropic: selection by referral.** Fellowship candidates came from recommendations by members of the foundation's expert network. The team knew this could leave out innovators who might benefit from its support. It lacked the time and resources to search more widely.

**Choosing a large language model.** Project director Soomin Syd Kim was drawn to Anthropic's focus on safety as well as to Claude's capabilities. One capability stood out, the context window, meaning the amount of text the model can take in at once. In her words, "Claude's long context window was significant for us because we process a lot of news articles."

**The hundredfold year.** In the year the case study calls "last year," the foundation used Claude to review over 20,000 candidates. The year before, it had reviewed 200, so the pool under consideration grew one hundred times.